Diego is testing how his agent behaves from a clean start and wants none of the Claude Code settings from his own account or from the project folder to influence the run.

In the Claude Agent SDK, an empty list does this. Passing `[]` to `settingSources` (TypeScript) or `setting_sources` (Python) skips the user, project and local settings sources together:

```python
options = ClaudeAgentOptions(
    setting_sources=[],
)
```

In TypeScript the field is written `settingSources: []`. Leaving the option out has the opposite effect, because default options load all three sources, as the Claude Code CLI does.

An empty list is not a complete blank slate. Certain inputs load regardless of what the list contains, and managed policy is one of them, so Diego's test can still be subject to it.